The sandbox of a session on a self-hosted Claude Managed Agents server is where its files live when the session has no `/workspace` volume, so the end of the sandbox is also the end of those files. Pausing an agent ends the sandboxes of all its sessions, including the idle ones. Unpausing doesn't restore processes, logs, or files that were outside a `/workspace` volume.